On a logistics dashboard, a live panel shows an agent's progress as it examines delayed shipments. Testers report that the beginning of the activity is sometimes missing. The code sends the request, waits for that call to return, and only then starts listening.

The order is the problem. The event stream of a Claude Managed Agents session, which is one run of an agent, delivers only events that occur after the stream opens. Anything that happened between sending and listening is not delivered on it. The fix is the stream-first pattern: open the stream, then send the message. With the TypeScript SDK's beta namespace it looks like this:

```typescript
const stream = await client.beta.sessions.events.stream(session.id);
await client.beta.sessions.events.send(session.id, {
  events: [{
    type: "user.message",
    content: [{ type: "text", text: "Summarize the delayed shipments" }],
  }],
});
```

The panel then reads events with `for await (const event of stream)`.